Sending `is_error: true` on a `tool_result` block tells Claude, through the Claude API, that a client tool failed or a call was invalid. That result doesn't necessarily end the matter: the next response might contain a new `tool_use` block calling the same tool again. A tool-use loop that you write yourself should therefore cap how many retries it permits.